**Q: When Zoom's Windows Meeting SDK refuses something as unsupported, can I tell whether the meeting or the operating system is the limit?**

The two cases have separate global `SDKERR_*` codes. `SDKERR_MEETING_DONT_SUPPORT_FEATURE` (20) means that the current meeting does not support the requested feature. `SDKERR_SETTING_OS_DONT_SUPPORT` (25) means that the current OS doesn't support the setting.

Two more refusals appear in the same table of the partner-built Zoom plugin for Claude. `SDKERR_FAIL_ASSIGN_USER_PRIVILEGE` (19) means that the user cannot be assigned the new privilege, and `SDKERR_EMAIL_LOGIN_IS_DISABLED` (26) means that email login is disabled. These numbers come from the plugin's Windows troubleshooting guide for SDK v6.7.2.26830, which warns that error codes differ between SDK versions.